**Our Macs keep ending up in the browser when people sign in to the local Microsoft 365 connector in Claude Desktop on 3P. What should I check first?**

Check two things: the broker redirect URI on the Microsoft Entra app registered for local mode, and the Extensible SSO configuration profile on the device. On macOS, a fallback most often comes from one of these being missing.

With `microsoftAuthBroker` at `auto`, the connector switches from the OS identity broker to the system browser after an error that the broker cannot recover from. On macOS, it also falls back if the broker rejects the app's sign-in request. After you fix the cause, restart Claude Desktop, because the connector stays on the browser flow until then.